**Q: New to Claude Code. Is there a setting for how hard the model reasons by default, so I'm not choosing it all the time?**

Yes, the `effortLevel` key. It sets a default effort level for models that you haven't saved a level for. Lower levels are faster and cheaper on straightforward tasks, while higher levels reason more deeply on complex problems. The key is unset by default and can go in any settings file: user, project, local, or managed.

```json
{
  "effortLevel": "xhigh"
}
```

One exception matters: in your user file, `~/.claude/settings.json`, Claude Code ignores `effortLevel` for Opus 5.5, Sonnet 5.5, Haiku 5.5, Fable 5.2, and newer models.